**Weighing the cost of a home-built sandbox**

A factory automation vendor wants Claude to script queries against production-line sensors. A stray script on the host could disrupt equipment, so security is critical. The vendor also needs a custom runtime, and Anthropic's managed solution does not meet that requirement.

Those two conditions together point to self-managed sandboxed execution. In this implementation of programmatic tool calling, the pattern where Claude calls tools from code, the scripts run in a restricted container that the vendor operates.

The vendor gains safe programmatic tool calling on its own infrastructure and full control over the execution environment. In exchange, the system is complex to build and maintain. The team must manage both the infrastructure and the inter-process communication. A team with no need for its own environment could use Anthropic-managed execution on a supported platform and model.